# Case study: one support team, two scheduled agents, two different first events

A support team automated two weekly chores with scheduled deployments, the Claude Managed Agents beta feature that creates a session each time a cron schedule fires. Both needed `initial_events`, the list that starts each run. That list must hold at least one starting event, and only `user.message` and `user.define_outcome` count as one.

**The Monday summary.** The first agent writes a report on the past week's tickets and emails it to the team lead. One engineer proposed `user.message`, reasoning that sending email is an action in an outside system. The team chose `user.define_outcome` with a drafted starter rubric instead. The run exists to produce a single deliverable, and that is the case in which an outcome is the default, for deployments just as for sessions. Emailing or posting the result afterwards does not change this. A findings file, a dataset or a PR would be handled the same way.

**The Friday cleanup.** The second agent closes resolved tickets and escalates stalled ones. Its work consists of changes to records in the ticketing system, which leaves the outcome grader no artifact to score. It starts with `user.message`, the event also used for conversational runs and for runs with no checkable output:

```json
{"type": "user.message", "content": [{"type": "text", "text": "Close resolved tickets and escalate stalled ones."}]}
```

**A third event type.** The team also learned that a deployment's `initial_events` accepts `system.message`, although a session's `initial_events` does not. It can appear in the list, but one of the two starting events is still required.